Listings for used cars stopped generating the moment a dealership-software developer began marking each request with the dealer it came from. Every marked call returns a `400`. The product uses Claude in Microsoft Foundry, with a deployment hosted on Anthropic, and the dealers were registered as user profiles (records that attribute requests to end customers) in the company's Claude API organization.

The likely cause is a missing link. Until the organization that holds the Foundry resource is linked to the organization that creates the profiles, a request that carries the ID of one of those profiles returns a `400`. The Anthropic account team arranges the link and confirms it. Once it exists, the ID travels in this header:

```
anthropic-user-profile-id: uprof_011CZkZCu8hGbp5mYRQgUmz9
```

The developer should hold the header back until the confirmation arrives. A deployment hosted on Azure differs: contact the account team before sending any IDs.